A freelance web designer named Lucia wants Claude Code to clean up the stylesheets across a client's site, a job that could take hours. Her laptop goes into her bag in ten minutes and stays shut until morning. The code and the project's CLAUDE.md live in a GitHub repository.

When a task needs nothing outside the GitHub repository and the computer can't stay on, a cloud session is the right choice. It runs in a cloud VM that begins from a fresh clone of the repo and continues after the laptop closes. Lucia runs `git status`, pushes whatever the task needs, and starts the session:

```
claude --cloud "Remove unused rules from the stylesheets"
```

Anything that exists only on her laptop stays behind. Cloud sessions are open to Pro, Max, Ultra, and Team plans, and to Enterprise users with premium seats or Chat + Claude Code seats.